The admin panel that Renzo built shows roles as long strings of letters and digits, and the support staff keep asking him what each one means. He has been maintaining a hand-typed spreadsheet that maps those strings to readable labels.

The Get Compliance Role endpoint of the Claude API, `GET /v1/compliance/organizations/{org_uuid}/roles/{role_id}`, supplies the labels directly. Three string fields in its response matter here. `id` is the role identifier, a tagged ID with a readable prefix, for example `rbac_role_01SGBg3kEnZrdsVR2QmyJbvD`. `name` holds the role's name, and `description` holds its description.

Renzo can call the endpoint with his organization's UUID and the role ID he already displays. His panel then keeps `id` as the key, shows `name` as the label, and puts `description` underneath as explanatory text, which replaces the spreadsheet.